**Is there a flag or header that unlocks background workflow runs for a Managed Agent hosted through Amazon Bedrock?**

No. In Claude Managed Agents (beta), dynamic workflows let an agent write a program that runs many agents in phases, which the server executes in the background as a workflow run. They belong to the `multiagent_20261001` type of the agent's `multiagent` field. Amazon Bedrock accepts only the older type, `{"type": "coordinator", "agents": [...]}`, which delegates just to the agents it lists and can't start workflow runs. A Bedrock agent can still hand tasks to its listed agents, but it has no workflow runs, and advisor models are unavailable there as well. Outside Bedrock, `multiagent_20261001` with the `managed-agents-2026-04-01` beta header supports workflows.